Figures 5-8 of the S&P Global earnings-preview-beta report template (anthropics/financial-services) each cite S&P Capital IQ. Figure 5 is 1-Year Stock Price with Earnings Dates. Figure 6 is Stock Performance vs. Competitors over one year, indexed to 100. Figure 7 is LTM P/E vs. Competitors. Figure 8 is the Competitor Comparison table, listing ticker, company, market cap ($B), LTM P/E, NTM P/E, YTD % and 1-Yr %. The subject company's row takes the `highlight-row` class:

```css
.highlight-row { background: #e8eaf6 !important; font-weight: 600; }
```